**We keep many projects in one repository and use the Claude Code self-hosted runner. How do I get Claude to begin in a subfolder, and will that change which hooks load?**

Use the `--start-dir` option, added to the self-hosted runner in Claude Code 2.1.330. If you prefer an environment variable, the equivalent is `SELF_HOSTED_RUNNER_START_DIR`. Either one has Claude start its work in a folder of a repository.

It does not change which hooks load. Settings and hooks load just as they would if you had not set a start folder. The option moves only the place where Claude begins working.